Data subject rights under GDPR (the General Data Protection Regulation) come with a deadline, according to the `compliance-check` skill in Anthropic's Legal Productivity Plugin. Requests for access, rectification, erasure, portability, restriction and objection must be answered within 30 days. For complex requests, the skill says the period can be extended by 60 days. The skill advises verifying current requirements with authoritative sources.